No security, privacy or regulatory requirement is something that Anthropic's verifiable record of Access Transparency events was designed or certified to meet. A Claude Platform customer wondering whether that record suits its obligations must make the determination itself. The record is the transparency log, in beta on the Compliance API, which lets a customer detect removal or alteration of committed events and which Anthropic provides for informational purposes.